**How a redacted value can still reach Anthropic**

A value can arrive at Anthropic through Claude Code's self-hosted Agent Proxy even with redaction turned on. It may sit in the request path. It may travel in the GitHub traffic that the proxy relays, which Anthropic receives with values intact. Or the request may be addressed to one of Anthropic's own hosts, where Anthropic or the site's provider gets it unchanged, because forwarded requests keep their real values. These are the limits of `SELF_HOSTED_AGENT_PROXY_REDACT_HEADERS` and `SELF_HOSTED_AGENT_PROXY_REDACT_QUERY_KEYS`, which mask values in Anthropic's request check.